**Q: If I set `max_items = 0` on `anthropic_beta_rbac_groups`, I get nothing back, right?**

No, you get every group. In the Anthropic Terraform provider, which is in public beta, the `anthropic_beta_rbac_groups` data source treats a `max_items` value of 0 the same as leaving the argument unset: all items are fetched. `max_items` is a Number and the data source's only optional argument. It sets the maximum number of RBAC (role-based access control) Groups to fetch, so give it a positive number when you want a cap:

```hcl
data "anthropic_beta_rbac_groups" "some" {
  max_items = 10
}
```

That configuration fetches at most 10 groups into the read-only `items` list.